A developer runs very long Claude Code sessions with subagents and huge tool inputs. He asks how far back his organization's protection against plugins running the model's requests early actually reaches.

The README of Claude Code's sec-default mod, which remembers model calls so that a person's mod cannot carry them out before they are allowed, names these limits. Calls older than the newest 256 are not covered. Nor is what an input holds past its first 10,000 values, or what a held child was sent ahead of its newest 65,536 characters. A reload of the plugin forgets what it remembered. The model's text and thinking are not calls, so they fall outside the check. The rules it asks are the session's, not a subagent's own.